**Why a self-hosted runner image needs `python3`**

A runner image for Claude Code self-hosted environments, a Team and Enterprise public beta, should include `python3` because certain hooks delivered to sessions run it. Runners on v2.1.229 or later install those hooks next to the operator's configuration without overwriting it, while earlier runners ignore them. Their script content comes from fixed constants in Anthropic's own deployment, with no per-session or third-party input involved. These are the hooks supplied by Anthropic's control plane.